An agent that drafts itineraries for a travel-planning app produced an odd result, and the developer is piecing the run together from scattered print statements in his Rust service.

A Claude Managed Agents session (beta) has a trace he can open by URL. The address follows the pattern `https://platform.claude.com/workspaces/default/agents/sessions/{session_id}`. With the Rust SDK, he can log that link as soon as the session is created from its `SessionCreateParams`, using the returned `id`:

```rust
let session = client.beta().sessions().create(params).await?;
println!("Trace: https://platform.claude.com/workspaces/default/agents/sessions/{}", session.id);
```

One part of the link depends on the API key. The `default` segment is correct when the key belongs to the Default workspace. His team's key lives in a different workspace, so he replaces `default` with that workspace's ID before printing the link.